# Questions and Answers: Where Should Expertise Live?

These answers reflect Anthropic's guide "Skills explained", dated March 5, 2026.

**What is inside a Skill, and what is inside a subagent?**
A Skill is a folder that Claude loads when it is relevant to a task, and it contains instructions, code and assets. A subagent is a specialized assistant with its own context window, and it contains full agent logic. For comparison, prompts consist of natural language, Projects (workspaces with their own knowledge bases) hold documents and context, and the Model Context Protocol (MCP), which connects Claude to external systems, holds tool definitions.

**Both Skills and subagents can include code. Is that unique to them?**
No. MCP can include code as well. Prompts and Projects are the two that cannot.

**Several agents need the same security review procedure. Should each subagent get a copy?**
The guide advises against it. When multiple agents or conversations share a need, such as security review procedures or data analysis methods, the knowledge should become a Skill, because Skills are portable and reusable while subagents are purpose-built for specific workflows.

**When is a subagent the right choice?**
It fits when a task needs independent execution, specific tool permissions and context isolation. Teaching expertise that any agent can apply is the role of Skills.

**How does the guide summarize best uses?**
It pairs specialized expertise with Skills, specialized tasks with subagents, quick requests with prompts, centralized context with Projects and data access with MCP.